**Changing Statsig configuration from Claude: the conditions**

Creating a resource or changing configuration in a Statsig project from Claude comes with several conditions. Write access is needed, and the configuration changes must be authorized ones. Confirmation is required for updates and for sensitive operations, while the project's own permissions and review requirements continue to govern the work. These are the terms under which the Statsig connector, a plugin on the Claude marketplace, writes to a project.